BlockchainQuery, the Claude marketplace plugin that reaches 60+ blockchain networks through Pocket Network's decentralized RPC (remote procedure call) gateway, names Sui among its six supported protocols. Its listing shows two tools for Sui:

```
sui_get_balance
sui_get_object
```

Both begin with the `sui_get_` prefix, and they are the final two entries in the plugin's published list of tools.